Legal was the department tag on a Claude changelog entry dated December 16, 2026, and the entry concerned how edits to a counterparty's markup are presented. Anthropic said those edits now appear together as tracked changes, gathered in a single list, which lets the user decide on each change by accepting or rejecting it. The product that gained this redlining list is Claude for Word, Anthropic's add-in for Word.